**Getting the one-time relay token for an MCP tunnel in PHP**

Creating a tunnel in the MCP (Model Context Protocol) tunnels beta yields a one-time relay credential, and the place to read it is the create response, under the name `token`. PHP developers received this behavior on 2026-09-30, along with a new object on Tunnel that can be read but not written, called `transport`. Both came with Anthropic PHP SDK 0.53.0.